**Admin notes: controlling Developer API key creation in a Claude Platform organization**

Organization admins shape who can create Developer API keys, the Claude Console secrets used to call Claude, through roles and through settings.

**Roles.** Inside a given workspace, a Workspace Developer, Workspace Limited Developer, or Workspace Admin may create a legacy workspace key or a personal key scoped to that workspace. Organization developers who belong to the workspace may create workspace-scoped personal keys too. As an organization admin, you have the Workspace Admin role in every workspace.

**Settings.** The Security page of the Console, at `platform.claude.com/settings/security`, has two switches for turning off key creation. To stop new keys throughout the organization, turn off **Allow creating new API keys**. To stop only keys scoped to the default workspace, turn off **Allow creating new API keys in default workspace**.

**Handling requests.** Members are directed to an admin when **Create key** is disabled or missing, or when the Console reports that they lack permission. You can respond by changing the member's role, by changing the key creation settings, or by creating a service account key for the workload in question.

**What the third option hands over.** A service account key acts as a service account. It can work in a single workspace or in each workspace where that account's role permits API use. Archiving the service account stops the key, so check which workloads depend on an account before you archive it.